After rewriting his prompt a dozen times, a consultant still wants something it cannot give him: a reviewer who never saw how the draft was made and who must rule on every requirement.

Outcomes in Claude Managed Agents (beta `managed-agents-2026-04-01`) provides that reviewer. He defines an Outcome by sending a `user.define_outcome` event with a `description` for the writer agent and a `rubric` of criteria. After each writer turn, the platform starts a grader with the same model and tools as the writer. The grader opens with a fresh context window holding nothing but the rubric and the artifact, so the writer's reasoning is invisible to it.

The platform also does not let the loop continue until the grader gives a verdict on every criterion. A single prompt, however well written, cannot create this separation. The rubric still has to demand concrete evidence, or the grader may approve everything.